In Maven, one template covers every add-on of the Anthropic Java SDK: a block for the core library, then a block for the add-on, with matching versions and groupId `com.anthropic` in both. Only the second artifact name changes from one add-on to another, so a cloud platform integration fits the same shape. For the client-side MCP helpers, that second name is `anthropic-java-mcp`.

```xml
<dependency>
    <groupId>com.anthropic</groupId>
    <artifactId>anthropic-java</artifactId>
    <version>3.27.0</version>
</dependency>
<dependency>
    <groupId>com.anthropic</groupId>
    <artifactId>anthropic-java-mcp</artifactId>
    <version>3.27.0</version>
</dependency>
```